**What a channel manager can edit in Claude Tag**

Being made a channel manager for a Slack channel adds editable controls to that channel's Configure page on claude.ai. Beyond the lists of connections and plugins, a channel manager who opens the **Tools and access** tab finds two more cards that accept changes. One is labeled **Access bundles** and the other **GitHub repositories**. The role has to be held for the specific channel whose page you are viewing.